Amara is adding a side panel to a workshop app for Windows. The panel should list the names of the small-group rooms and show who has been placed in each one. It changes nothing and only displays.

In the Zoom Windows Meeting SDK, this is the job of the Data role, one of five roles that control breakout rooms. The breakout rooms guide in the partner-built Zoom plugin, in Anthropic's knowledge-work-plugins repository, says that its interface, `IBOData`, reads breakout room info, user assignments and names.

The pointer arrives through a callback on `IMeetingBOControllerEvent`, and Amara can store it as the guide's listener does:

```cpp
void onHasDataHelperRightsNotification(IBOData* pDataHelperObj) override {
    m_boData = pDataHelperObj;
}
```

Data appears in all three typical role combinations that the guide lists, which cover the host, the co-host and the regular participant.